A tabletop campaign note-keeper on Claude Fable 5.1 condenses everything older than ten turns into a paragraph it writes itself, then sends the ten recent turns untouched. Those recent turns still hold thinking blocks, and each block reasoned about the full history that the paragraph replaced. On a model with preserved thinking, the prefix check compares the content before each returned block, so the kept thinking is now invalid.

Code that trims, collapses, or summarizes older turns while keeping the latest ones unchanged has two ways out. It can let the API write the summary instead of producing its own. Or it can keep its own trimming and remove the thinking from the turns it keeps. On Claude Fable 5.1 a failed check is a possible 400 error, so the absence of errors doesn't prove the current approach passes.